**`scroll` inputs at a glance**

Four inputs define `scroll` in the Claude API computer use toolset, `computer_toolset_20260801`. `scroll_direction` is `"up"`, `"down"`, `"left"` or `"right"`. `scroll_amount` counts scroll-wheel clicks. `coordinate` is an optional `[x, y]`, and without it scrolling happens at the current cursor position. `text` optionally holds modifier keys. This call scrolls down three clicks:

```json
{
  "type": "tool_use",
  "id": "toolu_...",
  "name": "scroll",
  "toolset_name": "computer",
  "input": {
    "coordinate": [500, 400],
    "scroll_direction": "down",
    "scroll_amount": 3
  }
}
```